Mock family interviews were the test used to compare multiple AI models when a child welfare technology company was selecting an AI partner. Its conditions were guarantees against training on client data, SOC 2 certification and HIPAA compliance. Claude was picked for excelling in security and in appropriate boundaries, Anthropic's customer case study reports. The company was Binti, whose CEO Felicia Curcuru said that Anthropic "prioritizes security and trust above everything else," does not train on Binti's data, and "made HIPAA compliance straightforward."